**Q: Which parts of an advisor's job does the Claude for Financial Advisors plugin cover?**

Anthropic names these workflows: client onboarding, meeting preparation and follow-up, portfolio reviews, proposals, and compliance reviews. They are given as examples of the advisor workflows the plugin tailors Claude to. The plugin is a bundle of skills installed in Claude, and Anthropic presents these workflows as ready to run. Review steps and audit trails are built in, so an advisor has points at which to check the work and a record of what was done is kept.